**Can I catch all Claude Tag channel setup errors by checking for one HTTP status?**

No, the three channel setup errors in the Claude Tag API (beta, Claude Enterprise organizations only) each use a different status:

| `error.details.error_code` | Status |
| --- | --- |
| `slack_channel_set_up_settings_refused` | `400` |
| `slack_channel_set_up_environment_not_found` | `404` |
| `slack_channel_set_up_settings_conflict` | `409` |

What unites them is how far the request got. A setup request works in two steps: it sets the Slack channel up, and then it applies the settings. Any of these three codes means that the first step succeeded and the second didn't. Match on the code instead of the status, since other failures also return `400`, `404`, or `409`.